**Closing the terminal on a Claude Science remote machine**

Whether you can close the terminal without losing the Claude Science connection depends on the platform. With a Mac or with WSL on a Windows PC, the terminal must stay open, and a restart means running the command once more. A Linux machine can remain connected with the terminal closed, provided you said yes to the keep-it-running question during remote control setup.